An operations manager at an electronics retailer has two demands for automated support: chat replies must arrive before a shopper leaves the page, and emailed requests must lead to real steps such as starting a return. Tidio's Lyro agent, built on Claude, approaches the two channels differently, according to Anthropic's customer story. On live chat, Lyro delivers responses within 5-20 seconds while addressing common questions. For email, it relies on Claude's reasoning to tackle complex issues that require specific actions. Tidio CTO Marcin Gwizdała credited function calling, the feature that lets a model call functions in a company's system, saying of the models Tidio used: "Function calling in Claude models helped understand constraints and make plans."